**Three `user` messages, checked block by block**

These messages come from an agent on the Claude Messages API that uses async tools. A running result (`status: "running"`) defers a slow custom tool call, and a late result delivers the outcome afterward. Call `toolu_01` went async earlier and has just finished.

*Message A* follows a response with `stop_reason` `tool_use`, two direct `tool_use` blocks, and an `mcp_tool_use` block with no result.

```json
{ "role": "user", "content": [
  { "type": "tool_result", "tool_use_id": "toolu_02", "content": "3 rows" },
  { "type": "tool_result", "tool_use_id": "toolu_03", "status": "running", "content": "Build started" },
  { "type": "tool_result", "tool_use_id": "toolu_01", "content": "Scan done: 0 findings" }
] }
```

This is correct. One message answers both calls, a first result may be a running one, and the late result for `toolu_01` may travel with them.

*Message B* answers `toolu_04`, which Claude's code made through programmatic tool calling. The job needs 20 minutes.

```json
{ "role": "user", "content": [
  { "type": "tool_result", "tool_use_id": "toolu_04", "content": "Job 8 continues; fetch its output later" },
  { "type": "tool_result", "tool_use_id": "toolu_01", "content": "Scan done: 0 findings" }
] }
```

This is correct too. A call from Claude's code can't be async, and the code waits only about 4 minutes. The application sends a final result inside that window, says that the job continues, and lets a later tool call return the output. Another call's late result is welcome in the same message.

*Message C* is message A or B with the user's new question, "Is the build done?", added as text. That isn't allowed. The MCP connector call is unfinished in A, and the run of Claude's code is unfinished in B, so only `tool_result` blocks can appear. The same holds for an unfinished server tool call. The question waits for a response that leaves none of them open.